A team that wants an agent's commits to appear in Git history under its own bot identity can change the author on a self-hosted Claude Managed Agents server. Left alone, the server uses the name `Claude` and the email address `noreply@anthropic.com`. Replacing them means setting two values together: the name in `git.commit_author_name` (`CMA_GIT__COMMIT_AUTHOR_NAME`) and the address in `git.commit_author_email` (`CMA_GIT__COMMIT_AUTHOR_EMAIL`).